Printing the whole response struct was Viktor's stopgap while building a Go chess-coaching server. Players now need to see only the explanation of the move.

In the Anthropic Go SDK, `message.Content` holds Claude's reply as content blocks, the separate parts of one message. Viktor ranges over them, calls `AsAny()` on each, and type-asserts the result to `anthropic.TextBlock`. When `ok` is true, `textBlock.Text` has the words:

```go
client := anthropic.NewClient()

message, err := client.Messages.New(context.Background(), anthropic.MessageNewParams{
	Model:     anthropic.ModelClaudeOpus5_6,
	MaxTokens: 1000,
	Messages: []anthropic.MessageParam{
		anthropic.NewUserMessage(anthropic.NewTextBlock("Explain why castling early helps.")),
	},
})
if err != nil {
	log.Fatal(err)
}

for _, block := range message.Content {
	if textBlock, ok := block.AsAny().(anthropic.TextBlock); ok {
		fmt.Println(textBlock.Text)
	}
}
```

A block that isn't text leaves `ok` false, and the loop moves on to the next one.